Finishing what is already underway remains possible after a Claude Managed Agents session reaches its spend cap, while starting anything new does not. A client can still send `user.custom_tool_result`, `user.tool_result` or `user.tool_confirmation`. It can send `user.interrupt` as well, though with every thread paused at the cap that event is accepted, ignored and left out of the event list. A `user.message` is refused with a 400 naming the permitted four, which are called settle events.